**Q: How do I get the oldest organization webhooks first when I list them through the Claude API?**

Set the optional `order` query parameter to `asc`. On the beta endpoint `GET /v1/organizations/webhooks`, `order` sorts the organization's webhook endpoints by `created_at`, the time each endpoint was created. It accepts two values, `"asc"` and `"desc"`. Without it, the API uses `desc`, which puts the newest endpoints first.

```bash
curl "https://api.anthropic.com/v1/organizations/webhooks?order=asc" \
    -H 'anthropic-beta: webhooks-2026-10-07' \
    -H "Authorization: Bearer $ANTHROPIC_API_KEY"
```

The sort is on creation time, not on `updated_at`. The `anthropic-beta` header shown here is required, and a request without it returns `404`.